**What to put on a worker machine, and what to leave off**

A machine that runs workers for a self-hosted Claude Managed Agents server shouldn't carry the server API key, the key that client code uses to call the server. Give the workers a container or VM with nothing in it that needs protecting. The settings a worker does get are the server's address, an environment ID and an environment key. They arrive as `ANTHROPIC_BASE_URL`, `ANTHROPIC_ENVIRONMENT_ID` and `ANTHROPIC_ENVIRONMENT_KEY`, the three variables in the output of the admin CLI's `cma-server-admin bootstrap` command.